**What Claude's legacy memory holds**

Legacy memory, the memory-from-chats experience that a small number of Claude Team and Enterprise organizations still use, concentrates on work-related context that improves collaboration. It covers four kinds of information: the user's role, projects and professional context; communication preferences and working style; technical preferences and coding style; and project details and ongoing work. The user sees this information in the memory summary or, for a project, in that project's summary.